The credit metric hierarchy check in the 3-statement-model skill, from Anthropic's anthropics/financial-services repository, validates that the Upside scenario shows the strongest credit profile of the three cases. Leverage should run Upside < Base < Downside, since lower is better. Coverage and liquidity should each run Upside > Base > Downside, since higher is better. If debt covenants are known, the skill also tells Claude to add explicit compliance checks that compare actual metrics with the covenant thresholds.